**Why a stdio server lingers after an MCP Inspector tab closes**

Closing or reloading a tab of the MCP Inspector web client does not stop a stdio server process right away. The backend waits 60 seconds before shutting the connection down, and the process ends only at that point. The delay exists so that a page returning from a reload or from an OAuth redirect can resume the connection it had. What the backend keeps alive during that window is called a session.